**Smallest possible emoji GIF: what's the save call?**

Anthropic's slack-gif-creator skill labels this call as maximum optimization for an emoji, where `builder` is a `GIFBuilder` from `core.gif_builder` that already holds the frames:

```python
builder.save(
    'emoji.gif',
    num_colors=48,
    optimize_for_emoji=True,
    remove_duplicates=True
)
```

Three of the skill's size-reduction methods are combined here. `num_colors=48` cuts the palette down from 128 colors, `optimize_for_emoji=True` switches on emoji mode, which auto-optimizes, and `remove_duplicates=True` removes duplicates. Keep in mind that the skill tells Claude to apply its optimization strategies only when asked to make the file size smaller.